A game studio's level-design helper started generating a large terrain map, and Claude then asked to pause until it was ready. The helper saved that response, and now the designer abandons the map.

The generation is an async tool call on the Claude Messages API, answered earlier with a `running` result. The pause is a call to the wait tool, which the app declares in `tools` and holds unanswered until a result is ready. When ending the slow call early, the app checks the last response in `messages`. Any `tool_use` block there with no result, such as this held wait call, gets its answer in the same message as the `failed` result. The recommended answer to a wait call is `A result arrived.`

```json
[
  {"type": "tool_result", "tool_use_id": "toolu_02", "content": "A result arrived."},
  {"type": "tool_result", "tool_use_id": "toolu_01", "content": "Job 5. This tool call was stopped before it finished. Its outcome is unknown.", "status": "failed"}
]
```